**Code review: an offboarding script for Claude Enterprise**

The script under review uses the Python SDK and an Enterprise Admin API key to offboard someone from a Claude Enterprise organization:

```python
import anthropic

client = anthropic.Anthropic()

# Lock the departing member out
user = client.beta.organization.users.sign_out("user_01AbCdEfGhIjKlMnOpQrSt")
print(f"id: {user.id}")
```

**The call is well formed.** The beta sign-out method takes the member's `id` from the member list and sends no request body. On success the API returns 200 and the member record, with role and every other field untouched.

**The comment promises more than the call does.** A signed-out member holds on to their seat and role, and nothing stops them from logging back in at once. The call also has effects beyond this organization, since it ends sessions across the person's whole Claude account, other organizations and any individual plan included.

**Suggested change.** Offboarding calls for removal, `DELETE /v1/organizations/users/{user_id}`, under the `write:members` scope:

```python
removed_user = client.organization.users.remove("user_01AbCdEfGhIjKlMnOpQrSt")
print(f"id: {removed_user.id}")
```

```json
{
  "type": "user_deleted",
  "id": "user_01AbCdEfGhIjKlMnOpQrSt"
}
```

Removal frees any purchased seat the member occupied for the organization's pool.

**Follow-up for the author.** Confirm what happens to the person's identity provider account. Left active, it allows automatic provisioning to restore the member at their next sign-in. If the organization requires single sign-on, disabling that account is another way to keep the person out: new sign-ins stop, although the name stays on the member list.